# Design note: a worker that saves flagged messages on arrival

**Context.** Our organization on Claude Platform receives Safety Cases, which Anthropic sends for us to investigate. Investigation through the Safety Cases API (beta, within the Compliance API) means reading every flagged message in a case's `transcripts` list, one retrieval per `item_id`.

**Decision 1: fetch immediately.** The worker reads and stores each message as soon as it sees the case, instead of waiting for an analyst to open it. Flagged messages expire. A read reports the deadline in `content_expires_at`, and the ceiling is 28 days counted from the message's `created_at`, not the case's. Keeping the case open adds no time. We also don't schedule reads against `content_expires_at`, because a message can stop being readable ahead of it.

**Decision 2: authenticate with Workload Identity Federation.** The worker is a workload, so we create a federation rule in the Claude Console carrying the `flagged_messages:read` scope. The rule matches the worker's one exact identity, and the service account behind the rule holds the admin role. The person setting this up needs the admin role in the Claude Console organization too.

**Decision 3: treat the token as organization-wide.** A `flagged_messages:read` token covers every workspace in its organization, including when it was obtained for just one. A single worker therefore serves all our workspaces, and we do not count on a per-workspace token to limit its reach.

**Decision 4: parse loosely.** Anthropic can introduce new types for `actor`, `read_reason`, and `content_unavailable_reason`. The worker stores the full response and accepts unfamiliar types, so a new value never blocks a save.